**Q: Running Claude Code unattended with the retry watchdog. If a usage limit gets lifted early, can it notice?**

It can, with a variable added in Claude Code 2.1.305. The mode you're describing is unattended retry mode, which goes by the variable `CLAUDE_CODE_RETRY_WATCHDOG`. Version 2.1.305 added a companion:

```
CLAUDE_CODE_RETRY_WATCHDOG_USAGE_LIMIT_RECHECK_MS
```

The Claude Code changelog gives its purpose as letting unattended retry mode notice "a usage limit that was lifted before its reset". That is your case exactly: the limit goes away ahead of its scheduled reset, and `CLAUDE_CODE_RETRY_WATCHDOG_USAGE_LIMIT_RECHECK_MS` lets the unattended session detect that.